**Q:** I thought shadow mode paused Inference hooks, but our endpoint is still getting prompts. Is something broken?

**A:** That is how shadow mode works. With Inference hooks in shadow mode, prompts and files or their details are still sent to the organization's endpoint. What changes is the effect of the endpoint's verdict: no verdict blocks a request or an upload.

You can confirm the setting in the Claude Compliance API activity feed (`GET /v1/compliance/activities`). The `shadow_mode` field of the `inference_hooks_config_updated` activity records whether the organization's Inference hooks run in shadow mode after that change. It is `null` when the update did not change it, so don't read `null` as "off".